Vaults are the Claude Managed Agents feature that handles credentials out of the box. Tokens for tools like MCPs, CLIs, and GitHub repos are held in a separate vault, and a proxy fetches and decrypts them only on demand. Before storage, vault credentials are protected with envelope encryption, and retrieving them requires a signed request token for verification. With Vaults, according to Anthropic, a team does not need to run its own secret store, transmit tokens on every call, or lose track of which end user an agent acted on behalf of.